**Claude Console organizations and self-hosted Claude Managed Agents**

A Claude Console organization can hold access to self-hosted Claude Managed Agents, and its members use that access by signing in to the Claude Console at https://platform.claude.com and switching to that organization. The product isn't open by default. Someone who doesn't belong to an organization that already has access requests it by contacting their Anthropic account team.